A billing-software company's agent server passes a customer account label along to an internal invoicing service, which acts on whatever value arrives. The operator must decide how much access to give engineers and support staff, and the two non-administrator options look identical.

On a self-hosted Claude Managed Agents server with single sign-on, `developer` and `user` do have the same access to agents, skills, sessions, vaults, memory stores, and environments. They differ when the server forwards session metadata to other services in request headers or agent tokens. A `developer` can set the forwarded keys to any value. A `user` who sets one receives a `403` error.

Since the receiving services might rely on those values, `developer` belongs only with people trusted to choose them, and everyone else gets `user`. In the `roles` list under `auth.issuers`, the operator maps the support group to `role: user` and the trusted engineers to `role: developer`.